# Decision guide: going back and looking things up in Claude Code

Several Claude Code shortcuts retrieve something, and they are easy to confuse. Pick one according to what you are trying to recover or find.

**You want to return to an earlier state of the session.** Press **Esc, Esc**. Two presses of Esc bring up the rewind/checkpoint menu, which rolls you back to a previous point. A session is a single run of `claude` in a directory, from launch to exit. The `/rewind` command covers the same need, rolling the conversation and/or your code back to an earlier checkpoint.

**You want a prompt you typed earlier.** Use **Ctrl + R**, the reverse search over your prompt history. It fits when you need the wording of an old request and have no wish to roll anything back.

**You want a command but cannot recall its name.** Type **`/`** to open the command menu. On an empty prompt it shows every command available in your setup, including custom, plugin and MCP-provided ones. MCP, the Model Context Protocol, is an open standard for plugging external systems into Claude as tools.

**You want to know which keys work here.** Press **`?`** during a session. Shortcuts are not identical everywhere: they vary slightly by terminal and IDE, and `?` displays the exact list for the one you are using.

| Looking for | Press or type |
| --- | --- |
| An earlier checkpoint | Esc, Esc |
| A past prompt | Ctrl + R |
| A command | `/` |
| This environment's shortcuts | `?` |